**Where to set `ANTHROPIC_AUTH_TOKEN` or `apiKeyHelper` for a Claude Code gateway**

`ANTHROPIC_AUTH_TOKEN` carries a bearer token for an LLM gateway, and it prevents Claude Code's login prompt only when set somewhere read before first-run setup. Three locations qualify: a shell export, the `env` block in `~/.claude/settings.json`, and managed settings. If the gateway reads the `x-api-key` header, use the `apiKeyHelper` setting instead (a command that supplies the key), placed in `~/.claude/settings.json` or managed settings.

```bash
export ANTHROPIC_AUTH_TOKEN=your-gateway-token
```